Jonas, a biotech startup founder, never uploaded a protocol layout of his own and has placed two Markdown layouts in the project folder. He wants to know which one will be used.

The clinical-trial-protocol skill for Claude Code, in Anthropic's `anthropics/healthcare` repository, handles this in its Step 2 Clinical Protocol Foundation subskill. Without a user-provided template, it tells Claude to list all `.md` files in the `assets/` directory. Exactly one file is used automatically. With several, Claude presents a numbered list and asks: "Multiple templates found. Please select: [list templates with numbers]". Either way, the stored source is `"template_source": "directory"`. Because Jonas has two files, he will be asked to pick. Had `assets/` held no template and none been user-provided, the subskill would display an error and exit.